**`terminal_reason` values in the TypeScript Agent SDK**

`terminal_reason` is an optional field on `SDKResultMessage`, on both success and error results, that records why the agent loop ended. Its type is `TerminalReason`, and it takes one of these 19 strings:

`"completed"`, `"max_turns"`, `"tool_deferred"`, `"aborted_streaming"`, `"aborted_tools"`, `"hook_stopped"`, `"stop_hook_prevented"`, `"background_requested"`, `"blocking_limit"`, `"rapid_refill_breaker"`, `"prompt_too_long"`, `"image_error"`, `"model_error"`, `"api_error"`, `"malformed_tool_use_exhausted"`, `"budget_exhausted"`, `"structured_output_retry_exhausted"`, `"tool_deferred_unavailable"`, `"turn_setup_failed"`.